Everyone in a department passed the end-of-course AI quiz, yet the training coordinator at a pharmaceutical company still cannot say who is able to apply AI to an actual task. She needs a way to confirm who is competent.

Anthropic's Enterprise AI Transformation Guide for Life Sciences suggests that organizations can create certification programs that validate competency through real-world assessments rather than multiple-choice tests. The guide presents this as an option alongside hackathons and peer mentorship, all in service of training that builds real capability as AI moves from pilots to organization-wide adoption.

If the coordinator takes this route, she replaces the pick-an-answer test with an assessment grounded in real work, and the certificate then rests on what a person shows in that assessment.